A publisher's editorial tools run behind its firewall and reach Claude through an MCP tunnel in Claude Enterprise. While filling in the Tunnel OAuth configuration in claude.ai, an Owner pastes the authorization server's internal address into **Token endpoint**, and the field rejects it. The address is on a different host from the sign-in page.

That field accepts two kinds of URL and no others:

* A URL under `tunnel.anthropic.com`.
* A URL on the same origin as the one entered in **Authorization endpoint**.

The internal address is neither. To use the first kind, the team routes the authorization server through the tunnel and puts that route's tunnel hostname in **Token endpoint**. This also addresses the usual reason a browser sign-in succeeds while the connector never connects, which is a token endpoint that Claude can't reach. Members have to connect again after the change.